A staff training platform builds course handbooks with Claude on Microsoft Foundry (hosted on Azure). The handbooks end abruptly, and the developer hopes to complete each one across several calls using a Claude Fable model.

Resumable Messages spread one assistant turn over multiple requests through a resumption token, which is what the handbooks need. The model choice has to change, though. On Microsoft Foundry (hosted on Azure), the feature is in beta on the Messages API for seven models: Claude Opus 5.5, Claude Opus 5, Claude Opus 4.8, Claude Sonnet 5.6, Claude Sonnet 5.5, Claude Sonnet 5, and Claude Haiku 5.5. Claude Opus 5.6 is not on that list, and neither is any Claude Fable or Claude Mythos model.

The developer picks one of the seven and sends the `resumption-2026-10-08` beta header. Microsoft Foundry (hosted on Anthropic) has a different list.